**Q: I've got a long argument to make about grouping MCP tools. Should I just start a big Discord thread? And where do call notes end up?**

Use GitHub instead. The MCP Progressive Disclosure Working Group prefers GitHub Discussions on its repository, modelcontextprotocol/progressive-disclosure-wg, over prolonged Discord threads. The preference follows from one of the group's principles, which is to document trade-offs and discussions instead of dictating a specific implementation. Notes from the group's synchronous calls are uploaded to GitHub Discussions too, so they remain available for future reference. If you missed a meeting of this Model Context Protocol working group, look there for the notes, and post your detailed case about grouping in the same place.